A developer who runs a dream, the Claude API's asynchronous job for reorganizing a memory store, and wants the original store left intact gets that from the default: the output lands in a newly created memory store. Someone who wants the reorganized content written into the store that was read needs the other option. That choice is made by setting `output_behavior` to `update_existing`. Both behaviors are part of the Dreams API, currently a research preview.